"If my students get good at working with AI, will they still need to understand structural engineering?" A civil engineering instructor raises this worry when his college proposes adding AI skills to the program. He fears the new material will crowd out the knowledge that makes a graduate an engineer.

Claude Academy addresses the concern in "AI's impact and your discipline", a lesson in its course on teaching AI Fluency. One of the lesson's key takeaways is that AI Fluency amplifies rather than replaces disciplinary expertise, which the lesson describes as understanding a field's core values, methods, and ways of thinking. It also calls such expertise part of the foundation for meaningful AI integration. The instructor can bring this position to the curriculum meeting and argue for teaching AI Fluency together with engineering fundamentals.